A teammate pasted a credential into a group chat by mistake. It is the one Fatima's monitoring tool uses to start an automated investigation by Claude, and she needs the old value to stop working now.

The credential is the API token of a Claude Code cloud scheduled task (research preview; Pro, Max, Ultra, Team and Enterprise plans). Each task has its own token, scoped to triggering that task only. Fatima opens the **Edit scheduled task** dialog on the web, where two controls sit next to the token in the API trigger's panel. Both take effect immediately:

- **Regenerate** rotates the token. The previous one stops working, and the **Token generated** dialog shows the new one once.
- **Delete token**, the trash icon next to **Regenerate**, turns off API access and removes the API trigger.

Her monitoring tool still needs access, so she regenerates and copies the new token.